**The `x` and `y` fields in browser use**

`x` and `y` in a coordinate target of Claude's browser use tool (`browser_toolset_20260801`) are viewport pixels: positions in the pixel space of a full-viewport `screenshot`. The origin lies at the top left of the rendered page, and no desktop or window frame surrounds it. Nothing in the toolset declares display dimensions. Supported models such as `claude-opus-5-5` infer the viewport size from the screenshots your application returns, so those images should all have one consistent size.